A bakery chain's agent drafts supplier orders before dawn on a timer. The developer wants one log row per morning that pairs the start with its result and links to the work done.

Claude Managed Agents webhooks (beta, on the Claude API and Claude Platform on AWS) offer three events for scheduled deployment runs. `deployment_run.started` marks the start. `deployment_run.succeeded` means the run created its session, and `deployment_run.failed` means it did not. The result event carries the same `data.id`, the run ID, as the start event, so that value keys the row.

Fetching the deployment run gives its `session_id`, or the error details after a failure. "Succeeded" covers only the creation of the session; following the work itself means subscribing to session events. Manual runs emit none of these three events and will not appear in the log.